**Q: `display: "updates"` on Claude thinking. GA or beta? Which header? ZDR status?**

**A:** It's in beta. Thinking progress updates, the short notes that Claude returns as text in `thinking` blocks when `display` is `"updates"`, are turned on with the beta header `thinking-display-updates-2026-08-18`. With the Python SDK, you pass that string in the `betas` list of `client.beta.messages.create`:

```python
response = client.beta.messages.create(
    model="claude-opus-5-6",
    max_tokens=16000,
    betas=["thinking-display-updates-2026-08-18"],
    messages=messages,
    thinking={"type": "adaptive", "display": "updates"},
)
```

As for zero data retention (ZDR), the feature is eligible, with one caveat: restrictions apply to Covered Models.